Dmitri, a systems administrator, is writing a bash hook for a Claude Code plugin. The plugin's settings file mixes values at the top with prose notes below, and he wants only the values.

Those values are the YAML frontmatter, the block between the two `---` lines of a `.local.md` settings file. The hook example in the plugin-dev toolkit's plugin-settings skill extracts it with `sed`:

```bash
FRONTMATTER=$(sed -n '/^---$/,/^---$/{ /^---$/d; p; }' ".claude/my-plugin.local.md")
```

The command selects the range running from one `---` line to the next, deletes the marker lines and prints what remains. The result, stored in `FRONTMATTER`, is the settings lines without the markers. For a file whose frontmatter holds `enabled: true` and `mode: standard`, the variable contains those two lines. Dmitri changes the path to match his plugin's name and keeps the expression as written.